The HIPAA configuration is one of two setups in which a Business Associate Agreement (BAA) executed with Anthropic extends to Claude Code. It applies to local sessions in the Claude Code CLI or in the Code tab in Claude Desktop, used with a Claude for Enterprise account. The organization needs HIPAA enabled, plus either the unified HIPAA configuration applied or the earlier configuration for Claude Code (local mode) and Cowork (local mode).